# Pull request description: track "read" and "not read" per organization

**Job:** daily comparison of stored Activity Feed attestation activities with the Security posture endpoint of the Claude Compliance API.

**Problem.** The job treated every run alike, so failed calls distorted its alerts.

**Order of work (unchanged).** A run starts once the daily re-read of the feed has completed and late activities are stored. It lists linked organizations for their `uuid`, calls the endpoint once for each, applies the set-aside rules, takes the newest stored activity per control by `created_at`, looks up the control's single decision-table row (Match, Expected, or Look into), and acts.

**Changes**

- *First run is recorded.* We keep a list of organizations that return 200, each with the `evaluated_at` of its first 200. That time is the organization's first run.
- *404 means not read.* An organization that the endpoint does not serve returns 404 on every run, and it is marked not read.
- *Calls are paced and 429 responses are handled.* If calls still fail after retries, the organization is not read on that run. A failed call is never recorded as a change.
- *Look into needs a repeat.* A Look into verdict triggers action only when the next run that reads the organization shows it again. A run that did not read the organization neither counts toward the wait nor restarts it.

**Exceptions to the wait.** Row 6, where a failing check may be shown as Passed, is acted on at once. Rows 10 and 11, where our store lacks an activity, follow the placeholder rules instead.

**Reviewer check.** With a Look into on Monday, exhausted retries on Tuesday, and the same Look into on Wednesday, the job acts on Wednesday.